`matter-workspace` is a skill in the corporate-legal plugin, also called the Corporate Counsel plugin, in Anthropic's claude-for-legal GitHub repository. It manages matter workspaces, each of which keeps one client's or engagement's context separate from every other. The skill describes itself as a thin file-management layer for private practitioners who serve multiple clients, whether solo, at a small firm or at a large firm. Substantive skills in the plugin read it when they need to know which matter they are working in.